**Q: I'm new to the Anthropic PHP SDK and want to work with organization-level admin resources. When were those added, and where did they go on the client?**

Version 0.44.0 of the Anthropic PHP SDK, dated 2026-08-26, added the Admin API organization resources under `client.beta.organization`, so they first appeared in the client's beta namespace. About a month later, version 0.53.0 (2026-09-30) reported that the Organization API endpoints were generally available (GA).

The 0.44.0 release carried a few other additions. It added the `thinking-display-updates` beta, introduced the `SessionThreadAgentEntry` type to represent a session thread's agent, and added missing public beta values to the `AnthropicBeta` enum.